**Sending a program's agent requests through Claude Platform on AWS**

A developer who wants an application, rather than a person at a terminal, to run Claude Code against Claude Platform on AWS (Anthropic's API with AWS authentication and billing) can reuse the command-line configuration. The program sets the provider switch `CLAUDE_CODE_USE_ANTHROPIC_AWS` and the workspace in `ANTHROPIC_AWS_WORKSPACE_ID`, then supplies AWS credentials or a workspace API key in `ANTHROPIC_AWS_API_KEY`, all ahead of the call that spawns the Claude Code subprocess. This works because the environment variables honored by the CLI are also read by the Agent SDK.